**I'm defining a type for the response before I write my client. What exactly comes back when I fetch a compliance group from the Claude API?**

A successful (200) call to Get Compliance Group, `GET /v1/compliance/groups/{group_id}`, returns one JSON object with seven fields: `id`, `created_at`, `description`, `name`, `roles`, `source_type` and `updated_at`. Three of them can be null: `created_at`, `updated_at` and `roles`. An example body:

```json
{
  "id": "rbac_group_012rppKaSVsmTo6NqRDXQXNF",
  "created_at": "2025-03-12T18:22:41.123456Z",
  "description": "All members of the engineering organization",
  "name": "Engineering Team",
  "roles": [
    "rbac_role_01SGBg3kEnZrdsVR2QmyJbvD",
    "rbac_role_01HtCd4mFoAseWS3RnzKcwE7"
  ],
  "source_type": "scim",
  "updated_at": "2025-03-14T09:05:17.456789Z"
}
```

The `roles` field is an array of strings when it has a value, and every other field holds a string.